**Which plugins are loaded, where, and at what version? (TypeScript Agent SDK)**

To see the name and install location of every plugin loaded in a session, call `reloadPlugins()` in the TypeScript Agent SDK and read `name` and `path` from the entries of the `plugins` array. A version string may be there too, under `version`, but only for plugins whose manifest declares one. Because it simply echoes what the plugin author wrote in the manifest, it needs validation before your code relies on it.

```typescript
// q is the Query object that query() returned
const result = await q.reloadPlugins();
console.log(result.plugins.map((plugin) => plugin.path));
```